The metaprompt recipe in the Claude Cookbook has Claude write the first draft of a prompt. It is a notebook, `misc/metaprompt.ipynb`, in the `anthropics/claude-cookbooks` repository. A developer building support ticket routing can try it to get an initial classification prompt, the prompt that asks Claude to summarize a ticket and label its intent.